**`REPL` and `tool_input.code`**

`REPL` is the tool that runs the JavaScript Claude writes in Code Mode, an experimental Claude Code feature that is off by default. A `PreToolUse` hook that matches `REPL` can check the code itself, and it finds the JavaScript in `tool_input.code`. This differs from a hook written under a name like `Bash`, which checks an individual tool call made by the code rather than the code.